"Confirm Event/State Handling" is the fourth check of the Video SDK Flutter preflight runbook in the Zoom plugin for Claude (anthropics/knowledge-work-plugins). It gives three instructions. Participant state should be keyed by user/session IDs. Subscribe and unsubscribe transitions should be reconciled for video, audio and share streams. Reconnect events and device-change events should be treated as first-class state transitions.